The Zoom Chatbot API, the bot-level integration for Zoom Team Chat, supports rich cards in the messages that a bot sends. The `build-zoom-team-chat-app` skill in the partner-built Zoom plugin, found in Anthropic's knowledge-work-plugins GitHub repository, names four things these cards can hold: buttons, forms, dropdowns and images. The skill points to a separate Chatbot Message Cards file as its complete card component reference.